Failing to sustain behavior change once workflows have been transformed is a deeper risk for agentic AI programs than the technical rollout, which accounts for only half the challenge. That warning accompanied a prediction that 2026 will be when organizations stop exploring agentic AI and begin scaling it through redesigned workflows and whole business units. Both the warning and the prediction are Deloitte's, from the 2026 State of AI Agents report published by Anthropic.